# Code Review: A Script That Removes an RBAC Group

A teammate at a Claude Enterprise organization submitted this shell snippet. It calls Delete RBAC Group, a beta endpoint of the Claude API that only Claude Enterprise organizations can use.

```bash
curl https://api.anthropic.com/v1/organizations/rbac_groups/$RBAC_GROUP_ID \
    -X DELETE \
    -H 'anthropic-version: 2026-10-21' \
    -H "Authorization: Bearer $ANTHROPIC_API_KEY" \
    > /dev/null
```

**Request shape: approved.** The URL, the `DELETE` method and the authentication are right. The key is supplied as a Bearer token through the `Authorization` header.

**Version header: fine to keep.** One reviewer asked whether `anthropic-version` is mandatory. For this endpoint it is an optional string header, and `2026-10-21` is the value that Anthropic's own curl example sends.

**Discarded output: please change.** Redirecting to `/dev/null` throws away the response body, and the body is where this endpoint reports its specific failures. The code sits at `error.details.error_code`. With HTTP 400, that field can hold `rbac_group_grants_owner_access` or `rbac_group_owner_access_unconfirmed`, and whoever runs the script cannot tell the two apart once the body is gone. Save or print the response.

**Unrecognized errors: add a fallback.** The script should also cope with failures that carry none of the endpoint's own codes, since every Claude API method can return the general HTTP errors too.

**Missing note on group type.** Add a comment saying that groups with source type `"scim"`, which an identity provider provisioned, cannot be deleted through the API while a directory is connected.